`useAutoModeDuringPlan`, the Claude Code key that controls classifier review of shell commands in plan mode, can be set in user, local or managed settings. The effect of a `false` depends on where it is written:

- In managed settings or `--settings`, it turns the classifier review off.
- In a user or local file, it can also turn the review off, unless that file is excluded with an option such as `--setting-sources`. Ignoring an excluded file requires Claude Code v2.1.314 or later.
- Cloud sessions can ignore a `false` in a user or local file.